A developer at a furniture retailer has been asked to put an automated chat assistant from Zoom on the company's website, and she wants Claude's help with the work. The relevant material is the `virtual-agent/web` skill, titled "Zoom Virtual Agent SDK - Web". It belongs to the partner-built Zoom plugin in Anthropic's knowledge-work-plugins GitHub repository, a Claude plugin for planning, building and debugging Zoom integrations.

The skill covers the Zoom Virtual Agent SDK for web embeds in four areas: launching chat by campaign or entry ID, event-driven controls, user context updates, and deployment that is safe under a Content Security Policy (CSP). To get it, she installs the `partner-built/zoom-plugin` directory as a local Claude plugin. The skill file is `skills/virtual-agent/web/SKILL.md`, and it links to Zoom's official docs at https://developers.zoom.us/docs/virtual-agent/web/.